**Pull request: record judge reasoning and run details in our hillclimb adapter**

*Context.* Our adapter writes `state.json` in hillclimb state schema v2, the file that the renderer turns into `report.html`. A variant (the baseline or a candidate change) can run a test case several times, and each run, or rep, becomes one `RepResult`. Until now we emitted only `scores`, the map from metric id to number. That was enough because `scores` is the one `RepResult` field not marked optional, but reviewers could not see how a number came about.

*Changes.*

1. The judge's rationale now goes in `explanation`, keyed by metric id, with one string per metric.
2. Latency and token counts go in `perf`, which maps perf field ids to numbers and stays separate from the graded metrics.
3. `model` is filled from the response, so it identifies the model that produced the rep.
4. `transcript` holds the conversation as a `Turn[]`.
5. `attachment` gives the relative path to the rep's output screenshot, when there is one.

```json
{
  "scores": { "clarity": 8 },
  "explanation": { "clarity": "Steps are ordered and each one is explained." },
  "perf": { "latency_s": 3.4, "out_tokens": 512 },
  "model": "<model id from the response>",
  "attachment": "shots/case-07-r0.png",
  "transcript": [
    { "role": "user", "content": "Explain how to reset the router." },
    { "role": "assistant", "content": "First, unplug the power cable." }
  ]
}
```

*Left out on purpose.* The record above has no `rep` number. Reps count from 0, and a missing `rep` takes the entry's position in the `RepResult[]` array. We write reps in run order, so the first entry is rep 0 without our stating it.